**Briefing: Reported Results of Lex's Adoption of Claude**

*Company.* Lex is a writing platform that uses Claude to give AI assistance to professionals, academics and creative writers. Its purpose is to help them improve their content and streamline the writing process. Anthropic's case study classifies Lex as a small company, located in North America, in the entertainment industry, and lists its product as the Claude Platform.

*Business figures.* The case study reports three numbers, and each is tied to a particular moment:

- **Signups:** 25,000 new signups, counted within 24 hours of the launch of Lex's AI-powered features.
- **Churn:** a 20-30% reduction in monthly customer churn, meaning the rate at which customers leave each month. This came after Lex fully implemented Claude.
- **Cost:** a 50% decrease, also after full implementation.

The cost figure has a specific baseline. Founder Nathan Baschez explained that it was measured against another vendor's offering: "A 50% reduction in cost from a competitive model we had previously used was helpful to the business!" The case study does not name that model.

*User outcomes.* Beyond the numbers, the case study says that Lex's users, who range from business professionals to academics to creative writers, consistently reported three changes. They had more confidence, they were more productive, and they were more willing to take on challenging writing projects. These outcomes are presented as user reports and come without percentages.